Your starting point for storing Sealed Safety Data in your own bucket depends on the platform you use. On Claude Models on Google Cloud (Anthropic managed), begin with "Set up Enterprise Frontier Safeguards on Claude Models on Google Cloud (Anthropic managed)." On Claude Platform on AWS, begin with "Set up Enterprise Frontier Safeguards on Claude Platform on AWS," and handle the bucket by following the customer-owned storage steps. Enterprise Frontier Safeguards, often shortened to EFS, is in beta.